# Geometry of the tres-tx-story flow diagram

`tres-tx-story` is a skill in the TRES Finance plugin for Claude Code. It explains a blockchain transaction and draws its asset movements as an inline SVG. The drawing has a viewBox 640 units wide and three nodes whose positions the skill says must not be changed. All three are placed relative to a vertical coordinate named `node_centre_y`.

```
Left wallet circle:    cx=90,  cy=node_centre_y, r=46
Contract rect:         x=248,  y=node_centre_y-55, width=160, height=110, rx=12
Right wallet circle:   cx=550, cy=node_centre_y, r=46
```

Arrows occupy the space between these shapes. An outflow, which is a movement from the left wallet to the contract, starts at x=136 and ends at x=246, so its midpoint is 191. An inflow goes from the contract to the right wallet, from x=410 to x=504, with midpoint 457. The arrow for gas drops downward at x=90. According to the skill, these x values come from the node edges and must not be adjusted, since they keep labels in the clear gap between nodes.

Each outflow or inflow label is centred on its arrow's midpoint x and raised 12px above the arrow, with `text-anchor` set to `"middle"`, a font size of 10.5px and a weight of 500. Two labels may never share a y coordinate, and `text-anchor="start"` is forbidden for labels near node edges.

Text inside the nodes is capped as well. A wallet circle takes three lines at most: name, monospace address and role. Wallet names over 10 characters are truncated. The contract rectangle takes up to five lines (name, subname, function, monospace address and type), each centred at x=328 and no wider than 152px, roughly 21 characters at 9px. Anything longer is cut.